**Listing my message batches from Ruby only gives me 20 of them. How do I get all of them without fetching each page by hand?**

List methods in the Claude API are paginated, so `list(limit: 20)` hands you one page. The Anthropic Ruby SDK attaches an auto-paginating iterator to every list response. Call `auto_paging_each` on the page, and the SDK requests further pages as they're needed:

```ruby
anthropic = Anthropic::Client.new
page = anthropic.messages.batches.list(limit: 20)

page.auto_paging_each do |batch|
  puts(batch.id)
end
```

When you want only one item from the page you already hold, index into its `data`. For example, `page.data[0]` returns the first batch on that page, and `page.data[0].id` gives its ID.